Marcus maintains a scheduling server that refuses any call lacking its API key, but works fine with or without an extra client label. As he adds this remote MCP (Model Context Protocol) server to Claude as a custom connector, he wants a missing key to stop things early, while a missing label should be harmless.

The **Required** setting on each request header gives him that split. A request header is a fixed value that Claude stores and sends on every request to the server, and the **Add custom connector** dialog asks whether each one is **Required**.

* **Required header with no stored value at connection time:** the connection fails.
* **Optional header with no value:** Claude omits it from the request.

Marcus marks the key header as **Required** and leaves the label header optional. With no label stored, Claude leaves that header out.